When a customer presses Stop in Dele's support chat, he cannot tell which of their follow-up messages were still waiting. He tracks them in his own array, which drifts out of step with the session.

The TypeScript Agent SDK can report them. When the Claude Code CLI implements the `interrupt_receipt_v1` capability, `interrupt()` resolves with an `SDKControlInterruptResponse`. That receipt lists the messages that were pending when the interrupt arrived.

Dele confirms support by reading `capabilities`, the list of protocol behaviors on `SDKSystemMessage`, the initialization message:

```typescript
let receiptsSupported = false;

if (message.type === "system" && message.subtype === "init") {
  receiptsSupported =
    message.capabilities?.includes("interrupt_receipt_v1") ?? false;
}
```

If the flag is true, he awaits `interrupt()` and uses the receipt in place of his array. The `capabilities` field itself requires Claude Code v2.1.205 or later and is absent on earlier CLIs.